**Since Mythos models take effort on Amazon Bedrock, I assume Claude Platform on AWS works the same way?**

That assumption doesn't hold. Claude Platform on AWS has its own availability list, and no Claude Mythos model appears on it for effort, the parameter that sets how many tokens Claude spends on a response.

Fifteen models are supported there, and the set is identical for the Messages API and for Managed Agents: Claude Fable 5.2, Claude Fable 5.1, Claude Fable 5, Claude Opus 5.6, Claude Opus 5.5, Claude Opus 5, Claude Opus 4.8, Claude Opus 4.7, Claude Opus 4.6, Claude Opus 4.5, Claude Sonnet 5.6, Claude Sonnet 5.5, Claude Sonnet 5, Claude Sonnet 4.6 and Claude Haiku 5.5.